The number that `messages/count_tokens` returns on the Claude API is not strictly a count of what the developer wrote. It might also take in tokens that Anthropic adds automatically for system optimizations, known as system-added tokens. These carry no charge. A developer's bill reflects only that developer's content, even when the pre-send count of input tokens includes the added ones.